So that agents could drive terminal I/O directly, Deepgram open-sourced a terminal API, adapting its tools to the agent instead of adapting the agent to its tools. The decision reflects a view held by Kris Efland, the company's VP of Engineering, for whom Claude's differentiator is the ecosystem of Claude Code, Cowork, MCP, skills and subagents. In his words, "Claude is the only frontier model where the surrounding system is good enough that we've reshaped our own infrastructure around it."